Before a quote package is prepared for a supplier, the document library and the item master in the ERP (enterprise resource planning) system need to agree on which revision of the part is in play. If the library says one revision and the item master says another, Claude is told to halt. Claude for Manufacturing's `supplier-quote-request` skill calls this condition a revision mismatch and lists it first among its two hard stops, the conditions that block instead of warning.